`key_file` names the file that holds the agent identity private key, the key that a self-hosted Claude Managed Agents server uses to sign short-lived tokens naming its agents. In the settings file it looks like this:

```yaml
agent_identity:
  issuer: https://agents.example.com
  key_file: /run/cma-server/agent-identity/signing-key.pem
```

Two other settings keep the private key out of files. `key_secret` uses your secret manager, and `kms_key` uses AWS KMS or Google Cloud KMS.